An administrator reports an odd bug in a company's in-house AI assistant. She approved a workflow called `code-review` from the engineering team's Model Context Protocol (MCP) server, and a same-named workflow from a vendor's server now appears approved too. The assistant stores approvals by name.

Keying on names is the error. In the MCP Skills extension (`io.modelcontextprotocol/skills`), names are labels and are not guaranteed to be unique. A skill's identity consists of two parts: the identity of the server it originates from and the skill URI, such as `skill://code-review/SKILL.md`.

Hosts, the applications that connect to MCP servers, MUST preserve both server identity and URI in their registries, approvals and caches. The assistant's developers should therefore key all three stores on the pair. The URI alone is also insufficient, so the two `code-review` skills remain separate even if their URIs match.